Dashboards in Claude Data, Anthropic's product formerly named Claude Dashboards, have three capabilities that govern how they look, load, and update. They can follow an organization's design system. They can load faster with caching. Each dashboard can also have a refresh cadence, meaning a schedule for how often it refreshes, which the user sets. Design systems and caching were among the features added at general availability.